**Which `container` value goes in a from-scratch retry?**

After a refusal, an application decides to let another model redo the whole turn and leaves the turn's blocks out of `messages`. The request that opened the turn is the pattern for `container`: send it the same way. The application should expect that server tools may execute a second time, throw away the blocks produced so far, and clear the unfinished block from what the user sees. These steps make up the start-again option of a Resumable Messages retry, a beta capability of the Claude API.